**When the agent answers without running the command**

A user of VS Code with GitHub Copilot may ask for a dice roll and get a reply even though no terminal command ran, despite having an Agent Skill that tells the agent to run one. This can happen because models differ in how reliably they use tools: certain models may try to respond by themselves, and others carry out skill instructions and commands consistently. The step to try in that case is switching to another model through the model dropdown in Copilot Chat.